With no accounting tool connected, an owner using Anthropic's Small Business plugin can upload files instead. PDF or photo bills go to `ap-processor`, which exports entries; an accounts receivable CSV goes to `invoice-chase`, which drafts reminders; statements and CSVs go to `month-end-prep`; CSVs and documents go to `tax-season-organizer`, where tax math is US-only; and a CSV feeds `cash-flow-snapshot`. To run connected, the first four need a ledger such as Xero, and `ap-processor` also needs Gmail or Microsoft 365. A ledger or a payments connector such as Stripe is enough for `cash-flow-snapshot`.